Before adopting async tools in an existing agent, scan its custom tool names for a collision. A request to the Claude Messages API that holds running results (`status: "running"`) or late results needs a particular entry in `tools`, and a tool that you defined yourself can't stand in for it or sit beside it under the same name. So a custom tool named `wait` has to be renamed, for example to `delay_step`. The name then belongs to the wait tool, `wait_20261101`, supported on Claude Opus 4.8 and newer models.